"I only deleted the old messages, and the recent ones are identical," says a developer whose beekeeping logbook assistant fails after a cleanup job. The job removes last season's entries from a conversation with Claude Sonnet 5.6.

Identical recent turns are not enough. On Claude models with preserved thinking, a thinking block depends on what came before it in the conversation. The Claude API's prefix check tests that dependence. When client code deletes older turns, or swaps them for a summary it wrote, the thinking in the surviving turns has lost the messages it followed. It fails the check, and the request can get a 400 error.

The cleanup job should therefore handle that thinking too: either remove it from the kept turns, or send `"drop_block"`, which needs `thinking.block_binding` and the `thinking-binding-controls-2026-08-01` beta.